Bringing every request, document, company and person involved in legal work into a single system is the job that Sandstone says its product does. The company states that legal experts and GCs, meaning general counsels, built it, and it calls the product the home for legal departments that are AI-native. These descriptions come from Sandstone's listing on the Claude marketplace.